**`/etc/apt/sources.list.d/claude-code.list`**

The file `claude-code.list` registers the Claude Code apt repository on Debian and Ubuntu. Once the signing key is saved at `/etc/apt/keyrings/claude-code.asc` and verified, these commands write the file for the `stable` channel and install the package:

```bash
echo "deb [signed-by=/etc/apt/keyrings/claude-code.asc] https://downloads.claude.ai/claude-code/apt/stable stable main" \
| sudo tee /etc/apt/sources.list.d/claude-code.list
sudo apt update
sudo apt install claude-code
```

Using the `latest` channel changes two parts of the `deb` line, the URL path and the suite name, so it ends in `https://downloads.claude.ai/claude-code/apt/latest latest main`.